Adding a password to a PDF in Python involves two values, a user password given first and an owner password given second. They are applied after all pages have been copied to the writer and before encrypted.pdf is saved. The call that takes them is `encrypt` on pypdf's `PdfWriter`, shown in the pdf skill of Anthropic's anthropics/skills repository.

```python
from pypdf import PdfReader, PdfWriter

writer = PdfWriter()
for page in PdfReader("input.pdf").pages:
    writer.add_page(page)
writer.encrypt("userpassword", "ownerpassword")
with open("encrypted.pdf", "wb") as output:
    writer.write(output)
```